Anthropic's RAG recipe, at https://platform.claude.com/cookbook/capabilities-retrieval-augmented-generation-guide, is a worked example of Retrieval Augmented Generation, which retrieves relevant information per query. The technique matters for a Claude support chatbot with large amounts of static and dynamic context, since including it all in the prompt can lead to high costs, slower response times and reaching context window limits. For support use cases in systems with extensive context requirements, RAG has been shown to increase accuracy, reduce response times and reduce API costs.